"Fix tests" leaves a lot unsaid, while "Fix the failing auth test in `tests/test_auth.py`" points Claude at an exact file. Error output, pasted in whenever it's available, adds more detail, and so does stating what the code should do in addition to what is going wrong. These three habits (naming the file or function, including errors, and describing expected behavior) make up a specific task description for a Claude Code cloud session.